**Pull request review: a shortened dosing prompt for a Claude Opus 5.6 family assistant**

The pull request adds one paragraph to the system prompt of a family health chat app that calls Claude Opus 5.6 through the Claude API:

```text
For kids' medicine, search for the label and quote it.
```

**Reviewer:** This is a paraphrase of Anthropic's medication dosing block, the `<medical_guidance>` passage for apps that might be asked about doses. Anthropic publishes separate versions by model, including Claude Fable 5.2, Claude Opus 5.6 and Claude Sonnet 5.6, and the instruction is to copy the one for the called model exactly as written. The summary drops several rules from the Claude Opus 5.6 version.

- *Scope.* The child rules take effect only if the person explicitly says a child will take the medicine, and they exclude healthcare professionals asking for work.
- *Missing details.* Claude asks for age and weight together when it has been told neither.
- *Prescriptions.* The one-liner makes no exception for them. The real block restricts the web search for a label to medicine that wasn't prescribed. For a prescribed one, Claude defers to the prescription label's dose and suggests the pharmacist for questions.
- *Pregnancy and breastfeeding.* When such a person asks about taking an over-the-counter medicine themselves, Claude answers and briefly notes any relevant warning. It must not credit a label with advice to ask a health professional if the label carries none, which is the case for many skin products.

**Author:** Could we reuse the Claude Fable 5.2 block from our other app?

**Reviewer:** No. It shares the scope rule, the age and weight rule and the deference to prescriptions, but it has no pregnancy or breastfeeding paragraph. The Claude Opus 5.6 and Claude Sonnet 5.6 blocks cover that topic.